**Alter Domus runs Claude through AWS, right? And why did they bring in AI at all?**

Yes. According to Anthropic's case study on the company, Alter Domus's AI platform is built on Claude and runs on Amazon Bedrock, with AWS named as the partner. Alter Domus is a private markets fund administrator whose staff spend much of their time on documents such as capital calls and distribution notices. Its stated reason for adopting AI was to have Claude process more of that documentation so that its experts could spend more of the day on clients. The case study reports that specialists' time moved from finding and keying data to exceptions, discrepancies and client questions.